**Credentials for Code sessions on a remote build machine**

A games studio uses Claude Desktop with Claude Models on Google Cloud. Its developers run Code sessions on build machines over SSH, and the infrastructure lead is drafting instructions for setting up credentials on each machine.

The managed key `sshHostAllowlist` lists SSH hosts, and it took on an added role. From Claude Desktop v20.12914.0 (2026-12-31), with Claude Models on Google Cloud, the app gave these hosts a short-lived token from the user's Google sign-in for Code sessions. The token is good only for Claude.

One setting can stop it: if `inferenceVertexOAuthScopes` allows more, no token is sent. The lead adds the build machines to `sshHostAllowlist` and reviews `inferenceVertexOAuthScopes`. If a listed host receives no token, broader scopes in that key are the first cause to check.